**Which Anthropic API key do I use to check workspace rate limits through Google Cloud (Anthropic managed)?**

None: that request authenticates with Google credentials. On Google Cloud (Anthropic managed), a call to List Workspace Rate Limits, a beta Claude API endpoint, carries a bearer token taken from gcloud application default credentials:

```bash
-H "Authorization: Bearer $(gcloud auth application-default print-access-token)"
```

The shell runs the `gcloud` command inside `$(...)` and inserts the access token that it prints. The header looks like the one used at `api.anthropic.com`, since both are `Authorization: Bearer`, but the value differs. At `api.anthropic.com` it is `$ANTHROPIC_API_KEY`, and at `claude.googleapis.com` it is the gcloud access token.